# Decision guide: how a Claude for Government session ends

A session is one place where you are signed in to your Claude for Government account, either a browser or a Claude application. You can end a session in two ways from the Account portal, which is your personal area of the Claude for Government web portal. A session in the app can also end without any action from you.

**You want to sign out a browser or app somewhere else.** Open the **Sessions** tab. It lists every browser and Claude application where you are currently signed in. Find the row for the one you want and select **Sign out** on that row. Any listed session can be signed out remotely this way.

**You want to end the session you are using right now.** Use the page footer. Every page of the Account portal shows your email address at the bottom along with a **Sign out** button, and that button ends the current session. Your next sign-in may or may not prompt for credentials, since your agency's single sign-on setup determines that.

**You did nothing, and the app signed you out.** A session in the app ends after a period of inactivity whose length your agency sets. Claude Desktop then asks you to sign in again.

| Situation | Control | Session affected |
|---|---|---|
| Signed in elsewhere | **Sign out** on a row in **Sessions** | The one on that row |
| Finished in the portal | **Sign out** in the footer | The one in use |
| Inactive in the app | Agency-set inactivity period | The app session |